`tres-onboarding`, the entity onboarding skill in the TRES Finance plugin for Claude Code, builds a pause point into Step 6, Export Unidentified Addresses. The export produces a workbook of addresses that the user must review and fill in offline, so the skill tells Claude to offer to pause there and resume later. If the user prefers to continue immediately and label contacts at a later time, the flow skips to Step 8, Rollup Rules.